Every time he changes models, Daniel edits a dictionary of prices in his log-analysis pipeline so that its end-of-run cost line stays right. Last month he forgot, and the reported totals were wrong for a week.

His pipeline runs on Managed Agents (beta), so he can delete the dictionary for this purpose. The session's own `usage.list_cost` is the total cost of the session. It is the token cost at public list rates and is computed server-side, which leaves no rate table to keep in sync for the real bill. With the Python SDK:

```python
session_usage = client.beta.sessions.retrieve(session_id, betas=BETAS).usage
total = float(session_usage.list_cost.amount) / 100  # amount is in cents
print(f"total cost: ${total:.2f}")
```

`BETAS` is the betas value passed on each call. A rate table is still needed for one job: estimating what the same tokens would have cost on a different model.